Making better business decisions from invoice records starts with saying what the business does and which numbers count, such as monthly income or top-paying clients. Add the invoice data itself, even if it has gaps or inconsistent formatting, then ask for a dashboard aimed at those decisions. That combination of business description, key metrics, data and a clear dashboard request is how a user gets Claude to create a finance spreadsheet tailored to their situation.